Berth bookings, tide tables and fuel-dock stock each come from a different vendor at a small marina, and the developer of its harbor-office agent has written a separate adapter for every one. A fourth vendor is coming, and all four now say they host an MCP server.

MCP stands for Model Context Protocol, a standardized protocol. The MCP connector in Claude Managed Agents (beta, header `managed-agents-2026-04-01`) uses it to give an agent access to external tools, data sources and services. In place of another adapter, the developer declares each remote server in the agent's `mcp_servers` array with a `type` of `"url"`, a unique `name` and the server's endpoint `url`, then adds a matching `mcp_toolset` entry to `tools`. Credentials come later, when a session is created. One platform works differently: on Amazon Bedrock, AgentCore Gateways replace server URLs.